**Trade-off analysis: pin the conversation or keep routing it?**

A coding assistant on the Claude API starts each session on Claude Fable 5.1 and uses preserved thinking, which replays earlier `thinking` blocks so that later turns can use that reasoning. To save money, it sends short follow-up turns to an older model that cannot read Claude Fable 5.1 blocks. Those turns produce `model_binding_mismatch`.

*What the signal means.* It comes from the model check, which asks whether the current model can read a block's producer. Downgrades, cheaper-model routes and fallbacks can all raise it. It has no `pattern` and no header, and as of 2026-09-03 a model switch did not fail the request, in `"error"` mode or in `"drop_block"` mode of `prefix_mismatch_behavior`: the unreadable block was dropped and the response was a 200.

*Where the cause lives.* The history was not edited, so the transcript store is the wrong place to search. Look for code that picks the model ID turn by turn, and for router or fallback logic:

```python
model = CHEAP_MODEL if is_short(user_text) else "claude-fable-5-1"
```

*The two options.*

| | Pin to the producing model | Keep routing |
|---|---|---|
| `model_binding_mismatch` | Avoided | Expected on the older model's turns |
| Earlier reasoning | Readable on every turn | Absent from the older model's turns |
| Code change | Choose the model once per conversation | None to the routing rule |

Pinning looks like this:

```python
model = conversation.setdefault("model", "claude-fable-5-1")
```

A team that keeps routing has accepted that the older model works without the newer model's reasoning. Its reports should label these cases as reasoning lost by routing, separately from history edits.